**Worked example: an age subgroup analysis under the clinical-trial-protocol skill**

Suppose a protocol is being drafted with the clinical-trial-protocol skill from Anthropic's life-sciences repository, and the team wants to know whether the treatment works similarly in younger and older participants. Section 9.4.7, Sub-Group Analyses, handles this question. Its aim is to explore how consistent the treatment effect is across subgroups, and it is hypothesis-generating, not confirmatory.

Age is already on the pre-specified list, split as <65 years vs ≥65 years. The other pre-specified subgroups are sex, race/ethnicity, baseline disease severity and disease-specific groupings such as biomarker status, disease stage or prior treatment.

The test adds a treatment × subgroup interaction term to the regression model:

```
Outcome = Treatment + Subgroup + Treatment×Subgroup + [Covariates]
```

Here the age category fills the Subgroup slot. The p-value of the interaction term indicates whether the treatment effect differs between the two age groups. The skill regards P < 0.10 as suggestive of interaction, a more lenient cutoff than 0.05 chosen because these tests have low power.

A forest plot then displays the treatment effect in each age group as a mean difference, odds ratio (OR) or hazard ratio (HR) with a 95% confidence interval, next to the overall effect, so consistency can be assessed visually.

If the hypothetical interaction p-value came out at 0.08, the report would describe the difference and note that the finding is exploratory. Because several subgroups are tested without adjustment for multiplicity, false positives are a risk and the result calls for caution. It is reported in the exploratory analyses section, clearly labeled as exploratory, with its limitations acknowledged.